**Do short-lived machines need to register their addresses?**

A 3D-rendering service starts and stops machines all day, each with a new IP address. These machines host workers for self-hosted Claude Managed Agents, the programs that take work from the server and run the agent's shell and file tools in sandboxes. The developer has begun writing a registry so the server can find each machine.

She can drop the registry. Connections go in one direction: workers and applications connect to the server, and the server never connects to a worker. A new worker needs a route to the server's API address, and the server needs no route back.

Each piece of work arrives with a token that the server generated itself. It is one of the credentials that the server accepts, and Anthropic neither issues nor holds it.